A platform's customer may have working traffic one day and refused requests later, in a workspace where Enterprise Frontier Safeguards is on. One cause is that Anthropic took back the customer's approval for Enterprise Frontier Safeguards (EFS), which it is able to do after onboarding. Waiting for requests to fail is the slower way to learn of this. Routine post-onboarding checks of the customer's EFS approval status surface the change earlier.